**Q: So the customer finally wrote back after a week, and my old session is long gone. Does the claude-for-manufacturing plugin have to start the whole RFQ over?**

It picks up where the inquiry paused. In Anthropic's claude-for-manufacturing plugin, a new session brings in the private Open work page, reads the line for that RFQ reference, and opens the saved intake form from the page's copy. It then continues at `paused_at_step`, the step of Chain 1 (RFQ to quote) at which the inquiry was waiting, rather than starting again. The saved form keeps `open_questions`, the questions drafted for the customer, word for word and numbered as sent, so the session matches answers to questions without guessing.